**One bad key in my plugin values file: do the good ones still get saved?**

*I piped three options into `claude plugin configure --values-stdin` and one key had a typo. I figured Claude Code would skip it and keep the other two.*

It doesn't skip the bad key. If you pass a key the plugin's manifest doesn't declare, or a value that fails validation, the command saves nothing. It prints `Failed to save configuration:` with the reason and exits `1`. Validation checks each value against the option's declared type.

Fix the typo and run the command again with all three values. A successful run prints:

```text
Configuration saved. Restart Claude Code to apply it.
```

The `claude plugin configure` command requires Claude Code v2.1.285 or later.